Merging separately captured Zoom raw video and raw audio into one MP4 requires passing `ffmpeg` two inputs, each preceded by flags describing its format, then the output options `-c:v libx264 -c:a aac -shortest`:

```bash
ffmpeg -video_size 640x360 -pixel_format yuv420p -f rawvideo -i video.yuv \
       -f s16le -ar 32000 -ac 1 -i audio.pcm \
       -c:v libx264 -c:a aac -shortest output.mp4
```

Listening to the PCM file alone reuses its input flags: `ffplay -f s16le -ar 32000 -ac 1 audio.pcm`. These commands are shown in the Raw Recording guide of the partner-built Zoom plugin.